AWS's setup guide for Enterprise Frontier Safeguards (EFS) on Amazon Bedrock is at https://docs.aws.amazon.com/bedrock/latest/userguide/anthropic-efs-enterprise-data-controls.html. Follow it to set up EFS, which is in beta on Bedrock. The same guide is the reference for storage, keys, and Safety Cases on Bedrock, because Anthropic's other EFS pages describe the Claude Console, and Bedrock customers set up EFS through AWS.